A monthly Claude Team plan is billed at the beginning of each billing cycle, and the charge is based on the number of seats on the plan at that moment. For instance, a plan whose cycle starts on January 1 with 10 seats pays for 10 seats on January 1. Adding members or upgrading seats later in the cycle brings a separate, immediate prorated charge.